**Q: I've been pasting my Anthropic API key straight into my Python notebook. A friend winced when she saw it. Where is it supposed to go?**

Move it into a file named `.env`, saved in the same directory as your notebook. The file needs this line, with your real key between the quotes:

```bash
ANTHROPIC_API_KEY="your-api-key-here"
```

Your friend winced because a key written in code travels with the code, and it can end up committed to version control by accident. A separate `.env` file avoids that. One more step is essential: always add `.env` to your `.gitignore` file, so that Git leaves the key file out of your commits. The `python-dotenv` package can then load the key into your notebook's environment variables.